After joining a company that makes a city parking-finder app, a developer wants to keep her new work sign-in apart from the one she uses for side projects. She searches for a "create" step to run before signing in.

Anthropic's `ant` CLI for the Claude API needs no such step. Logging in with a profile name, the label for a saved login, creates the profile if it doesn't exist and shows an organization and workspace picker in the browser:

```sh
ant auth login --profile parking
```

Her manager has already sent the workspace ID, so she can also bind the profile directly to that workspace and skip the picker:

```sh
ant auth login --profile parking --workspace-id wrkspc_01...
```

Either way, the token belongs to one organization and at most one workspace. A login that names a profile also makes it the active profile.